**Briefing: Gamma for Organizations Buying Through the Claude Marketplace**

*What the product is.* The Claude Marketplace lists Gamma under the label "Visual communication platform" and marks it as powered by Claude. Its stated purpose is to convert ideas, or content a team already has, into polished presentations, documents, websites and more, and the listing puts the time required at minutes.

*How it handles brand consistency.* Three features address this: brand kits, workspace templates and smart layouts. Under the heading "Stay on brand at scale," the listing says these keep every deck and doc consistent across an entire organization.

*How it fits existing work.* Teams have two integration options. The Gamma API generates content programmatically. The Gamma connector lets users create directly from Claude, so that research, analysis and design happen without a change of tools.

*How it is purchased.* Gamma is available through the Claude Marketplace, where the listing carries a "Request to buy" option. An organization that has an existing Anthropic commitment can apply that commitment to Gamma. The listing invites organizations to contact the team to find the right path for them.

*Whose claims these are.* The descriptions of polish, speed and organization-wide consistency come from Gamma's Claude Marketplace listing.